Tidying her home directory, a site reliability engineer named Beatriz comes across a JSON file with Claude's name on it, outside the `.claude` folder. She wonders whether she is supposed to maintain it by hand.

The file is `~/.claude.json`. Claude Code reads settings from four files (user, shared project, project local and managed), and this is a fifth one that Claude Code writes for itself. Beatriz doesn't need to edit it.

It holds four kinds of content:

- her account details
- MCP server configurations
- per-project state, such as trust decisions
- the global config keys that the `/config` command writes for her

The name is close to `~/.claude/settings.json`, but that is a different file: the user settings file, meant for personal preferences such as theme, editor mode, default model and her own permission rules.